# Matter Mode and Documents Mode in the `/chronology` Skill: A Comparison

The `/chronology` skill in the litigation-legal plugin of Anthropic's claude-for-legal GitHub repository builds a dated timeline of events. Its two modes draw on different material.

**Extra context.** In `--matter` mode, the skill tells Claude to read `~/.claude/plugins/config/claude-for-legal/litigation-legal/matters/[slug]/matter.md`, where the slug is the matter's short identifier. That file supplies the case theory, key facts, key dates and the pivot fact used for significance tagging. Claude also reads the default matter folder pattern from the plugin's CLAUDE.md. In `--documents` mode, the additional reading is eDiscovery platform metadata by custodian and date range, provided a connector for Everlaw, Relativity, DISCO or Aurora is available, plus a Bates-range manifest or production index if the user points at one.

**Finding documents (Step 1).** Matter mode works in order: paths the user provided in the session (file paths, drive links, email exports), then the default matter folder expanded for the slug, then the entries in CLAUDE.md's `Document storage` table that the matter might touch. Documents mode starts from a production export or Bates set, read by Bates range and date. It adds an eDiscovery MCP connector when one is available, and raw custodial mailboxes or drive exports when the user supplies them.

**Thin coverage.** Both modes end with a question. Matter mode has Claude say the chronology will be incomplete and ask for key emails, contracts, internal memos or production letters. Documents mode prompts when coverage looks thin for a key custodian or date range.

**Standing of the output.** Matter mode must pass a conflicts gate first. Documents mode, run on an ad-hoc document set without a matter slug, is exempt, but the skill says its outputs should be treated as pre-matter research and not filed as if they were matter work product.